**A long, quiet tool run outlasts the connection**

A tool works for a long stretch, no events flow for several minutes, and the connection closes without reporting any error. The call may still be open. In Claude Managed Agents (beta) sessions with async tools, the server is allowed to end a silent stream, and ordinary drops happen as well. A client that stored the call's ID ahead of starting it, and the result ahead of sending it, somewhere that survives the client itself, is prepared to reconnect to the session's event stream.